**New to this. The Claude Code GitHub Action is opening PRs for us, but how do I teach it our team's conventions without pasting them into every comment?**

Write them once in a file named `CLAUDE.md` at the root of your repository. That file is the place for code style guidelines, review criteria, project-specific rules, and preferred patterns. In the Claude Code GitHub Action, Claude follows those guidelines both when it creates pull requests and when it responds to requests such as `@claude` mentions. Keep the file concise, because Claude reads `CLAUDE.md` on every run, and a shorter file helps hold down costs.